A researcher maintains a benchmark of math-tutoring conversations and wants to score five earlier Claude Opus releases side by side. Her first script glued version numbers onto a prefix, dots included, and the API rejected the results.

Claude API model IDs should be copied exactly and never constructed, since a wrong ID causes an API error. Each of these Opus versions has a fixed ID, held here in a Python dictionary:

```python
OPUS_IDS = {
    "Opus 5.5": "claude-opus-5-5",
    "Opus 5":   "claude-opus-5",
    "Opus 4.8": "claude-opus-4-8",
    "Opus 4.7": "claude-opus-4-7",
    "Opus 4.6": "claude-opus-4-6",
}
```

Claude Opus 5 has no second number, and the other four use a hyphen where the spoken name has a dot. These IDs suit a request for one named version. Someone who asks for "opus" alone gets `claude-opus-5-6`, Claude Opus 5.6.